**The `/rewind` command and Claude Code's prompt cache**

`/rewind` truncates a Claude Code conversation back to an earlier turn. The remaining history is the content the cache was built from at that point, and the system prompt and project context are unchanged, so the next request hits the earlier cache entry. That entry stayed warm even if the turn is older than the time to live (TTL), because every later turn read through the same prefix. Restoring file checkpoints alongside the conversation has no separate effect on the cache.